**`resourceTypes` on Linear's `webhookCreate`**

`resourceTypes` is one of the input fields of `webhookCreate`, the Linear GraphQL mutation that creates a webhook. The reference in the `linear-api` skill of Anthropic's claude-tag-plugins repository gives ten accepted values for it: `Issue`, `Comment`, `Project`, `Cycle`, `IssueLabel`, `Reaction`, `ProjectUpdate`, `Document`, `Attachment` and `User`. The field sits in the input next to `url`, `teamId`, `allPublicTeams`, `secret`, `enabled` and `label`.

```graphql
webhookCreate(input: {url, teamId, allPublicTeams, resourceTypes, secret, enabled, label})
```